**Which content scan results block a Plugin version from being served**

With content scanning enabled in a Claude Enterprise organization, a Plugin version assessed as `warn` can still be served to members. Three results block it: a scan whose `content_scan.status` is `errored`, a `content_scan.assessment` of `fail`, and a `content_scan.assessment` of `unknown`. Asking the Plugins API's Update Plugin endpoint (`POST /v1/organizations/plugins/{plugin_id}`) to serve a version with any of these results produces HTTP 400 with the error code `scan_failed`.